Claude Desktop 19.9903.1 is the minimum version to install on every device in an LLM gateway deployment before Claude Code's built-in safety check ends on February 16, 2027. On earlier versions, turns in Auto mode can fail after that date, showing an error such as `Auto mode needs a newer version of Claude Code`. An organization that installs Claude Code on SSH hosts itself should update those hosts first.